Error handling for the Claude Compliance API has to separate a key that cannot be used at all from a working key that asks for more than it holds. An invalid, deactivated or expired Compliance Access Key or Admin API key fails authentication, which comes back as `authentication_error` under 401 Unauthorized. A key in `x-api-key` that authenticates but lacks a scope the endpoint accepts is refused with `permission_error`, and the status for that case is 403 Forbidden.